`external_storage.create()`, reached in the Anthropic Python SDK through `client.beta.organization`, registers a Google Cloud bucket for customer-owned storage in Enterprise Frontier Safeguards (beta). Pass it a `display_name` and a `provider_config` dict holding `type` (set to `"gcp"`), `project_number`, `bucket_name` and `region`. Save the `id` on the returned object, because later setup steps need it. It looks like `estrg_01SDCCSbTxrXDpWc1phhtcfK`.

```python
import anthropic

client = anthropic.Anthropic()

storage = client.beta.organization.external_storage.create(
    display_name="Claude retention",
    provider_config={
        "type": "gcp",
        "project_number": "123456789012",
        "bucket_name": "acme-claude-retention",
        "region": "us-east5",
    },
)
print(storage.id)
```